No `platformKeys` field goes along when an on-chain wallet is uploaded to Tres Finance. What each wallet does carry is five fields: `name`, `identifier`, `parentPlatform`, `tags` and `"enforceCollectTransactions": true`. An Ethereum wallet, for example, would have `"parentPlatform": "ETHEREUM"` and might have `"tags": ["defi", "treasury"]`. These per-wallet variables feed the `updateBatchInternalAccounts` mutation, as laid out in the `tres-wallets-upload` skill of the TRES Finance plugin for Claude Code.